Refusal fallbacks on the Claude API retry a refused request on another model, called the fallback model. They are opt-in, so they run only when the application turns them on. Without them, a request that ends in a refusal simply stops, and the PHP SDK returns a message whose `stopReason` is `'refusal'` with no retry on a different model.